**Q: Docs for eight languages and two products sounds enormous. Won't the `claude-api` skill eat my whole context window the moment it turns on?**

It is designed to avoid that. The `claude-api` Agent Skill uses progressive disclosure, meaning Claude reads only the parts of the documentation that matter for your work and leaves the rest unloaded.

Three things decide what gets loaded: your project's language, the surface you are building on (the Messages API or the beta Claude Managed Agents), and the specific task, such as tool use, streaming or batches. If you are adding streaming to a Ruby app on the Messages API, for example, Claude pulls in the material relevant to that combination and has no need to load the Java Managed Agents docs.